An in-house lawyer at a construction firm asks for a review of a subcontractor's agreement and adds that the memo should go to the all-staff mailing list. He hasn't considered whether that audience changes the memo's legal protection. The vendor-agreement-review skill, in the commercial-legal plugin of Anthropic's anthropics/claude-for-legal repository, includes a destination check for this moment. Before producing output, Claude is to check where it is going. If the user has named a destination, such as a channel, a distribution list, a counterparty or "everyone", Claude is to ask whether it is inside the privilege circle, the group within which privilege is kept. According to the skill, public channels, company-wide lists, counterparty or opposing counsel, vendors, and clients (for work product) waive the protection. His all-staff list is a company-wide list.